Delegation, Description, Discernment and Diligence are the four competencies that run through all of Claude Academy's "AI Fluency for builders" course. They are presented as interconnected, and they shape every AI collaboration a learner carries out in the course. Together they are known as the 4D Framework, which serves as the anchor for each lesson that product people, designers and makers take there.